# How to Change Model or Effort With Minimal Prompt Cache Loss on the Claude API

Prompt caching bills a repeated request prefix at a reduced rate. Caches belong to a single model, and a change to top-level `effort` should be regarded as a fresh start for the cache. These steps limit the cost.

1. **Check whether the change is real.** Writing out the model's default `effort` value behaves the same as omitting it, so adding it explicitly costs no cache hits.

2. **Consider per-message effort.** It can keep the cache, provided both the model and the `thinking` setting in your request accept it. Otherwise the API answers with a 400, so consult the Per-message Effort documentation for supported combinations.

3. **Time the unavoidable changes.** Switch the model or top-level `effort` when the cache is due to break regardless. One such moment falls between conversations. Another is the first request following a compaction, as distinct from the request that sets the compaction off.

4. **Re-test short prompts.** The shortest prefix that can be cached differs from model to model. After a switch, a brief prompt that used to cache may stop, and one that was too short may begin caching.

5. **Trace unexpected misses.** Where the platform supports cache diagnostics, send a `diagnostics` object with every request. Its `previous_message_id` is `null` on the first request and holds the prior response's `id` afterward. This fragment shows a later request, with a placeholder value:

```json
{"diagnostics": {"previous_message_id": "<id of the previous response>"}}
```

The response's own `diagnostics` object names the point of divergence, which removes the need for payload logs. Without the feature, compare the two payloads directly.